An SDK that handles agents and sessions without trouble can still be too old to schedule a Claude Managed Agents run, since deployments arrived after the rest of the surface. In Python, `hasattr(client.beta, "deployments")` reveals whether support is there, and `ant beta:deployments --help` does the same for the `ant` CLI. Without `client.beta.deployments`, `client.beta.deployment_runs` or the CLI command, a developer can create the deployment over raw HTTP and leave an upgrade note marking what later simplifies to SDK calls. The request is `POST /v1/deployments`, sent with the beta header `managed-agents-2026-04-01`.